Claude Cowork integrates with the interconnected systems a startup runs on, according to Anthropic's "The founder's playbook: Building an AI-native startup." The playbook names the project management tool, the communication stack and data sources as examples. It stresses that this works without needing someone to build and maintain those integrations, and it notes that in Day Zero startups that someone is almost always the founder.